When a person asks Claude about records kept in Ontra, the answer is limited to data that person could already access, according to Ontra's listing in the Claude marketplace. The limit comes from the user's existing Ontra permissions, which the results are said to respect. This behavior is described for the Ontra MCP Server, the connection that lets Claude and other AI tools query Ontra data directly.